An MCP (Model Context Protocol) contributor who believes they qualify for a higher role does not have to wait for someone else to propose them. They can put their own name forward, provided they still line up the sponsorship that the role requires and those sponsors state their support in the nomination issue. SEP-2148 (MCP Contributor Ladder, created 2026-01-15) calls this self-nomination and prefers it, while treating nomination by a sponsor as an equally valid route.